**Q: I administer Claude Code for a few hundred developers. If I deploy our launcher centrally, what stops someone from exporting `CLAUDE_CODE_PROCESS_WRAPPER` with a path to their own script?**

Precedence stops them, as long as you deploy through managed settings. `CLAUDE_CODE_PROCESS_WRAPPER` names the launcher that Claude Code runs in front of the processes it starts from its own binary. When more than one source sets it, the managed settings value overrides both the user's `~/.claude/settings.json` and a value exported in the shell. Users therefore can't point those self-spawned processes at a different launcher.

Put the variable in the `env` block of managed settings. It takes effect on Claude Code v2.1.208 or later, and Windows machines ignore it and run unwrapped.